**How to block write routes on memory stores in Claude Platform on AWS**

Memory stores on Claude Platform on AWS live under `/v1/memory_stores`, and AWS IAM actions in the `aws-external-anthropic` namespace decide who may call those routes. These steps remove a principal's direct write access and identify the indirect path that remains.

1. **List the write actions.** `CreateMemoryStore` covers `POST /v1/memory_stores`, `ArchiveMemoryStore` covers `POST /v1/memory_stores/{id}/archive`, and `DeleteMemoryStore` covers `DELETE /v1/memory_stores/{id}`. `UpdateMemoryStore` covers `POST /v1/memory_stores/{id}` along with memory writes and version redaction.

2. **Don't rely on `Create*` and `Delete*`.** Creating, updating, and deleting a single memory all count as `UpdateMemoryStore`, as does `POST /v1/memory_stores/{id}/memory_versions/{id}/redact`. A `Delete*` deny leaves memory deletion and redaction available, and a `Create*` deny leaves memory creation available.

3. **Deny all four actions.**

```text
aws-external-anthropic:CreateMemoryStore
aws-external-anthropic:UpdateMemoryStore
aws-external-anthropic:ArchiveMemoryStore
aws-external-anthropic:DeleteMemoryStore
```

4. **Leave the reads alone if they are needed.** This deny does not touch `ListMemoryStores` (`GET /v1/memory_stores`) or `GetMemoryStore`.

5. **Check for `CreateSession`.** That action authorizes `POST /v1/sessions`. A principal holding it can attach a memory store to a session with `read_write` access, which is the default access level, and the session's agent can then write to the store. The deny in step 3 closes the write routes under `/v1/memory_stores` but not this route through a session, so review whether the principal holds `CreateSession`.